**`ChatClient`, `CommandChannel` and `RecordingClient`**

`ChatClient`, `CommandChannel` and `RecordingClient` are feature clients of the Zoom Video SDK for Web, each returned by a getter on `client`, the `VideoClient` singleton. As listed in the Zoom plugin's "Singleton Hierarchy: Navigation Guide", the first handles messages and files, the second sends text, and the third controls cloud recording. Every method shown returns `ExecutedResult`.

```
getChatClient() → ChatClient
  send(message), sendToUser(userId, message),
  sendFile(file, receiverId), downloadFile(fileUrl, ...)
getCommandClient() → CommandChannel
  send(text), sendToUser(userId, text)
getRecordingClient() → RecordingClient
  startCloudRecording(), stopCloudRecording(),
  pauseCloudRecording(), resumeCloudRecording()
```